Lucía, a release engineer, would like to pull an existing Zoom app's definition out, edit it, check it, and apply it back to the app.

The Zoom Marketplace API supports this through its Manifest tag, which has three operations. The Zoom plugin in Anthropic's `knowledge-work-plugins` repository lists them:

```
GET  /marketplace/apps/{appId}/manifest    getAppManifest
POST /marketplace/apps/manifest/validate   validatingManifest
PUT  /marketplace/apps/{appId}/manifest    updateAppByManifest
```

`getAppManifest` exports an app manifest from an existing app. `validatingManifest` validates an app manifest, and its path contains no `{appId}`. `updateAppByManifest` updates an app by manifest, using PUT on the same path that the export reads with GET.

Lucía can export the manifest, make her edits, validate the result and then send the update. All three paths sit under the base URL `https://api.zoom.us/v2`.